**When the Tax or VAT ID field appears during Claude signup**

The Tax or VAT ID field in the signup process for Claude Pro, Max and Ultra is optional, so filling it in is the subscriber's choice. It is also conditional. The field shows up after the subscriber has entered address information, and it does so only when that address is eligible for tax purposes. Before an address is given, or with an address that is not eligible, the field is not displayed.